Reusing the address of a self-hosted Claude Managed Agents server as the place to fetch token verification keys doesn't work: the server doesn't serve those keys at the paths that MCP servers and gateways request. The public keys need a home of their own, and a static web host can be that home. Pick a hostname you can keep, and write it as an `https://` URL without a path or a trailing slash. That address is the issuer URL, the first thing you choose when setting up agent identity.